**400 on the effort message in a credit retry**

*I retried a refused call on Claude Opus 4.8 with my credit token, left the per-message effort message in, and got a 400 about that message. Was keeping it wrong?*

Keeping it was the right first move. Claude Opus 4.8 and Claude Sonnet 5 both lack per-message effort, yet a Claude Opus 4.8 retry that redeems fallback credit should leave the message in. Once the retry returns a 400 error for the message, resend without the message and without the token.

Claude Sonnet 5 skips that first attempt: drop the message and the token together from the start. If your retry never had a credit token, simply omit the effort message on either model.